Sixty filled-in registration PDFs are sitting in a workshop organizer's inbox. Her plan for the afternoon is to open them one at a time, copy each answer into a table and count the vegetarian meals by hand.

Claude can do this collection step. She uploads the completed interactive PDF forms and asks for a spreadsheet that gives a quick overview of responses and cumulative totals:

```
Extract all the data from my completed registration forms and create an Excel spreadsheet with one row per attendee and columns for all form fields. Include a summary tab showing response distributions and totals.
```

The request spells out the structure she wants: each attendee on a row, each form field in a column, and a separate tab that summarizes how the answers are distributed.